Imagine a product listing with a capped price, a title of limited length, and several photos. In a Claude structured outputs schema (JSON outputs or a strict tool), each limit fares differently. Capping the price with `maximum` fails with a 400 error, as `minimum` or `multipleOf` would. Demanding two or more photos also fails, because arrays take nothing beyond `minItems` of 0 or 1. The title limit raises no error and isn't enforced, so verify it in your own code; that behavior belongs to `minLength` and `maxLength`. Some rules and limits vary on Claude 5.5 and earlier models.